After weeks of running agent sessions on a home server, its owner notices that Docker volumes keep piling up even though every container has exited. With the docker-memory demo from Anthropic's claude-quickstarts repository, that is expected, and cleaning up is a manual job.

On the host, only `/workspace` persists, and it lives on a per-session volume named `shs-mem-ws-<session_id>`. These volumes are never removed automatically. The memories themselves are kept by the server, not on these volumes. For each session that is dead, he removes its volume himself, filling in the session's ID:

```sh
docker volume rm shs-mem-ws-<session_id>
```

The session IDs appear in the `start.sh` log, in lines such as `[on-work] session=sesn_... (starting)`.